Compliance and audit controls of your own can govern tool execution when Claude Managed Agents (beta) uses a self-hosted sandbox, since the tools run on hosts that you configure, log, and audit. The effect stops at those hosts. Whether you pick a self-hosted sandbox or an Anthropic-run cloud environment, the compliance coverage of Managed Agents stays the same, and so does the length of time it keeps conversation history.